**I want to archive a Claude Platform workspace over the holidays and restore it in January. Will our API keys pick up where they left off?**

Don't use archiving as a pause, because it can't be undone. There is no restoring the workspace in January.

Your keys are affected in two ways. Within seconds, archiving the workspace also archives every Developer API key created for that workspace. Keys scoped to the organization, which choose a workspace through a workspace ID header on each Claude API request, can no longer act in the archived workspace either. Before archiving, move any workload you still need to another workspace.